**The prompt frame holds no raw file bytes**

The prompt frame is the Inference hooks request sent before inference starts (Claude Enterprise only), and raw file bytes are never part of it. An `attachment` block supplies `file_name`, `media_type`, `size_bytes`, and `text` when text is available. A `tool_result` block replaces binary parts, images for example, with placeholder markers. Only the file frame, which is sent to organizations that have **Check files** on, can hold a file's bytes.